Two nearly identical configuration files sit in the repository of an invoice-matching bot, one labeled for hosted runs and one for runs on company servers. Each prompt edit has to be copied across, and the copies have already drifted.

Claude Managed Agents (beta) makes the duplicate unnecessary. The model, the prompt and the tools are settings of the agent. The environment holds none of them; it sets where the tools and code run. A single agent definition therefore serves both an Anthropic-run cloud environment and a self-hosted sandbox, which is a workspace on your own infrastructure. The developer keeps one agent and edits its prompt in one place. To move work onto company servers, she keeps that agent, creates a `self_hosted` environment, and references the environment's ID in new sessions and deployments.